**Workshop handout: predict, then check, a Claude Opus 5.6 migration**

In this lab you swap a model ID on the Claude API, predict what fails, and compare your prediction with Claude's analysis. The new ID is `claude-opus-5-6`. Because a request that worked on the old model can return a 400 error on Claude Opus 5.6 after an ID-only change, read each project's Messages API requests first.

**Project A** uses `claude-opus-5` and turns thinking off.
**Project B** uses `claude-sonnet-5` and forces a tool call.
**Project C** uses `claude-opus-4-6` with a thinking budget and `temperature`.
**Project D** uses `claude-opus-4-5` with `top_p` and prefill, an assistant turn placed last in `messages`.

Write your predictions, then ask Claude for a read-only report in each project:

```text
/claude-api list what breaks moving to claude-opus-5-6. Don't edit code.
```

**Expected findings.** A and B each rely on an ability that Claude Opus 5.6 removes: it allows neither disabled thinking nor forced tool calls, and its default effort is lower than on Claude Opus 5 or Claude Sonnet 5. A will pay less per token. B will pay higher input and output prices.

C must drop both the budget and `temperature`, since Claude Opus 5.6 always thinks and rejects thinking budgets and sampling parameters. That applies to code from Claude Opus 4.6, 4.5 and 4.1. D must drop `top_p` and also the prefill, a further change for code from Claude Opus 4.5 and 4.1.

**Final step.** Have Claude migrate one of the projects:

```text
/claude-api migrate this project to claude-opus-5-6
```